**Beta status of the advisor tool**

The advisor tool, which lets an executor model consult a higher-intelligence advisor model mid-generation, has beta status everywhere it is offered. Three platforms carry it: the Claude API, Claude Platform on AWS, and Claude Models on Google Cloud (Anthropic managed). Requests must include the beta header `advisor-tool-2026-03-01`. With the Python SDK, the value goes in the `betas` argument of `client.beta.messages.create`:

```python
betas=["advisor-tool-2026-03-01"]
```